Plugin creation in claude.ai and the Claude desktop app is not available on every account. The sign is the plugins **Add** menu: if it shows neither **Create with Claude** nor **Create a plugin**, the account cannot create plugins. Two parties can switch the capability off. The user's organization can do so through an organization setting, and the IT department can do so through its configuration of the Claude desktop app.